Dara's expense bot behaves one way on her laptop and another way on a teammate's machine, although the Python code is identical. She built it with the Claude Agent SDK and gave `ClaudeAgentOptions` only a model, a system prompt and tools.

A likely cause is two fields she never set. Since `claude-agent-sdk` 0.2, an options object without `setting_sources` and `permission_mode` loads the user's and the project's Claude Code settings and lets the CLI pick the permission mode. Each developer's own configuration can therefore reach the agent. She states both values explicitly:

```python
from claude_agent_sdk import ClaudeAgentOptions

options = ClaudeAgentOptions(
    model="claude-sonnet-5-5",
    system_prompt="You approve or flag expense submissions.",
    setting_sources=[],
    permission_mode="default",
)
```

The empty list keeps those user and project settings out, and `"default"` fixes the permission mode in her code rather than leaving the choice to the CLI.